The task-management skill of Anthropic's productivity plugin lists five steps for Claude when a user says "done with X" or "finished X". Claude finds the task in `TASKS.md`, changes `[ ]` to `[x]`, adds strikethrough in the form `~~task~~`, adds the completion date, and moves the item to the Done section. The skill's format for a completed task is:

```markdown
- [x] ~~Task~~ (date)
```